Stop a Helm upgrade of a Claude Enterprise MCP tunnel if the rendered chart contains even one image whose digest you neither verified nor built for the release. The place to spot this is the `image` entries of `rendered.yaml`, which `helm template` writes before the change is applied. Docker Compose installs are held to the same standard. There the proxy image gets additional use, since a renewal that runs daily executes it too, taking the image from the `.env` setting `PROXY_IMAGE`.